**Q: We've got @Claude profiles attached at the org level, on the workspace and on a channel. When somebody tags @Claude in that channel, which one gets picked?**

All of them are applied. At the start of an @Claude session, every identity profile bound to any scope in the resolution chain is applied, additively. An identity profile is a named, reusable bundle of policy, and a scope is what it is bound to: the organization, a workspace agent scope, or a channel agent scope. Settings inherit from organization to workspace to channel.

In your setup, the session receives the org-level profile, the workspace profile and the channel profile together. The `config-guide` skill of the `claude-tag-troubleshoot` plugin documents this behavior.